**Q: I tried asking my old assistant "what do you know about me?" and got a vague summary. What should I ask so I can import the result into Claude? My Enterprise org is on legacy memory.**

Use the export prompt Anthropic recommends for memory imports, which is written to get all of your context in one chat. It asks the other service to list every stored memory and all learned context in a single code block, with each entry in this format:

```
[date saved, if available] - memory content
```

The prompt also tells the service to preserve your words verbatim where possible, not to summarize, group or omit entries, and to confirm afterward whether the set is complete. Claude's legacy import flow, on web and Claude Desktop, displays the full prompt. Imports remain experimental.